**`POST /v1/organizations/webhooks/{webhook_endpoint_id}`**

This is the Update Organization Webhook Endpoint operation in the Claude API's beta Organization endpoints. It modifies the organization webhook endpoint whose ID appears in the path. The update is partial: only the fields present in the request are changed, and a field that the request leaves out is not touched.

```
POST /v1/organizations/webhooks/{webhook_endpoint_id}
```